Every script in a data analyst's folder starts the same way: a small helper she wrote looks up her Claude API key in the shell environment and hands it to the client. She has pasted this helper into a dozen files and wonders whether it is needed at all.

With the Anthropic SDK for Python (the `anthropic` package, for Python 3.10 or later), it is not. The `Anthropic` client takes its API key from the `ANTHROPIC_API_KEY` environment variable by default, so the `api_key` argument can be omitted. Provided her key is stored under exactly that variable name, these two forms do the same thing:

```python
import os
from anthropic import Anthropic

client = Anthropic(
    api_key=os.environ.get("ANTHROPIC_API_KEY"),
)

client = Anthropic()
```

She can delete the helper and keep the second, shorter form.